**Q: Under what conditions does the advisor tool throw a 400 with async tools?**

The advisor tool is supported alongside async tools on the Claude Messages API, with one requirement on the advisor's `model`. That model must support async tools whenever the request contains any of these:

* The wait tool, which Claude calls to wait on async calls
* A running result, which reports a call still in progress
* A late result, which arrives later in the conversation

If one of them is present and the advisor's `model` doesn't support async tools, the request returns a 400 error. Any one item is enough, so a request can hit the error from the wait tool alone, before any async result exists. The fix is to choose an advisor model that supports async tools.